Splunk is used to observe, evaluate and secure agents, and it is a partner platform for Claude OpenTelemetry traces. Arize AI, also a partner, is a unified observability and evaluation platform for AI. What they receive are traces, the full records of single requests, which the Claude API and the Anthropic SDK generate for Messages API requests, tool uses and Managed Agents sessions and send over the OpenTelemetry Protocol (OTLP).